The SDK architecture pattern guide for the Zoom Video SDK for Web belongs to the video-sdk skill of the partner-built Zoom plugin in Anthropic's knowledge-work-plugins repository. It calls the SDK lifecycle strict: Create client → Init → Join → Get Stream, and only after that does an app use features and listen to events.

```
1. Create Client    →  client = ZoomVideo.createClient()
2. Initialize SDK   →  await client.init(language, dependentAssets, options)
3. Join Session     →  await client.join(topic, signature, userName, password)
4. Get Stream       →  stream = client.getMediaStream()  ← ONLY AFTER JOIN!
5. Use Features     →  await stream.startVideo() + client.on('event', handler)
```